A school timetabling assistant gets its room-booking and calendar tools from an MCP server as one set. The developer knows that tool definitions are cached by marking the final tool, and has started writing code to guess which of the server's tools will come out last.

No guessing is needed. With an `mcp_toolset` entry in a Claude API request, the developer doesn't control the order of tools inside the set. The `cache_control` marker therefore goes on the `mcp_toolset` entry itself:

```json
"cache_control": { "type": "ephemeral" }
```

When the set is expanded into individual tools, the API applies the breakpoint to the final expanded tool. A breakpoint on a tool caches the tool-definitions prefix from the first tool through that point, so the whole set falls inside the cached prefix. The computer use and browser use toolset entries follow the same rule of marking the entry.